While sketching a reporting service for a sports broadcaster, a backend developer notices two analytics entries listed together under the Admin API reference and drafts one client with one credential. The broadcaster's engineers work on the Claude Platform, while the wider company has Claude Enterprise.

The shared listing does not make them one service. The Claude Code Analytics API and the Claude Enterprise Analytics API are separate APIs with different key types. An organization that uses both products can provision both keys and query each API for its own data. So the service needs a Console Admin API key, created by an organization admin in the Claude Console, for daily per-user Claude Code metrics. It also needs an Analytics API key, created by the primary owner in claude.ai, for organization-wide engagement, adoption, and cost data.